`ANTHROPIC_API_KEY`, when present in your environment, is what the Claude SDK and the CLI send in place of your sign-in or token. On the Claude API, that can make a request fail when it adds, changes, or deletes an OpenTelemetry destination (the OTLP endpoint that receives API spans). Remove the variable from the shell before such calls:

```bash
unset ANTHROPIC_API_KEY
```

With the variable unset, the key no longer replaces your sign-in or token.